Noor, a cloud engineer, has been asked to get her company's security team approved for advanced work with Claude. The team reaches Claude through Microsoft Foundry, a sister team uses Google Cloud, and she isn't sure whether to apply first or configure something first.

Linking comes first. All three tiers of the Cyber Verification Program (CVP), which adjusts Anthropic's cyber safeguards for verified security professionals, are available through these cloud platforms once the link is made before applying:

- **Claude Platform on AWS:** link your account.
- **Claude Platform on Google Cloud:** link your project.
- **Google Cloud Agent Platform:** link your project.
- **Microsoft Foundry:** deploy a Claude model, then link your subscription.

For Noor's own team the order is deploy, link the subscription, then apply for Defense Access, Red Team Access, or Specialized Access. Amazon Bedrock has a different condition: a data retention exemption that covers CVP.